**Moving from Legacy ZDR to EFS, and the fallback**

Creating a new workspace that has your Google Cloud Storage bucket attached from the start is the fallback when an existing one can't be switched. You know this applies when the failed request's `message` says the workspace can't move to your own storage. Otherwise, a workspace on Legacy Zero Data Retention (ZDR) moves to Enterprise Frontier Safeguards (EFS), which is in beta, by having the activated bucket attached through the Claude Admin API.